**Where Anthropic shows a sample CLAUDE.md and a tests-first workflow**

Teams that want a concrete model for a project instruction file, or a demonstration of writing tests before code with Claude Code, can find both in one place. A sample project-level CLAUDE.md structure and a test-driven development walkthrough, which uses a user authentication system as its subject, make up the appendix of Anthropic's guide "Scaling agentic coding across your organization". The guide numbers that appendix Chapter 08.